**Claude's web search came back with odd results. Is there a way to see what it actually typed into the search, or is that hidden from me?**

It's visible in the response. When Claude uses its built-in web search tool, the response is made up of several types of blocks, and two of them help here. The `ServerToolUseBlock` shows the exact search query Claude used, so you can compare it with the user's original question. The `TextBlock` holds Claude's explanation of what it is doing. Reading the pair gives you both the query and Claude's own account of the step. These block types are described in the Claude Academy course "Claude with Google Cloud's Vertex AI".